**Q: My server logged rejected sessions during an MCP Inspector load test with `--load-connections 50`, yet the error rate shows no trace of them. Bug?**

**A:** That is intended. A connection that fails to open is not a call error, so it never counts in `errors` or `errorRate`. The run continues on the connections that did open, and the failures are recorded in the summary's `connections` block, which has `requested`, `opened`, `failed`, `connectMs` and `errorMessages`:

```json
"connections": {
  "requested": 50,
  "opened": 48,
  "failed": 2,
  "connectMs": { "min": 8.2, "mean": 21.7, "p50": 19.4, "p90": 33.0, "p95": 38.1, "p99": 41.8, "p999": 41.8, "max": 41.8 },
  "errorMessages": [{ "message": "Too many sessions", "count": 2 }]
}
```

Here two of 50 connections were refused with "Too many sessions", and the load ran on the other 48.